An exported `ANTHROPIC_API_KEY` takes priority over `ANTHROPIC_AUTH_TOKEN` whenever both exist, which matters when loading a Claude API token from the `ant` CLI. Unset the key before evaluating the `--env` output:

```sh
unset ANTHROPIC_API_KEY
set -a; eval "$(ant auth print-credentials --env)"; set +a
```

The key has no effect on credential printing itself. `ant auth print-credentials --access-token` always reads the named or active profile, whether or not the key is set.